A project running on Python 3.9 has to move to Python 3.10 or newer before it uses v1 of the Anthropic Python SDK, because 3.10 replaced 3.9 as the minimum supported version in that release. The rest of the environment can stay as it is. A project on Pydantic v1 may keep it, and so may one on Pydantic v2, as the SDK's v1 release supports both.